# Decision guide: will members get my uploaded plugin version?

In the Plugins API for Claude Enterprise organizations, storing a version and serving it are separate events. A version (type `plugin_version`, with an ID that starts with `pluginver_`) is a snapshot of the files from a single upload, and it never changes afterwards. The served version is the one that members receive. A pin holds the plugin to a chosen version, and the plugin object reports it in `served_version_pinned`.

| Plugin state at upload | What happens to the new version |
| --- | --- |
| Not pinned | It is normally served as soon as it is stored. When content scanning is on, members can lose the plugin. |
| Pinned | It is stored, and it is served only after someone chooses it as the served version. |

**Do you need proof that a release is live?** Read the plugin with `GET /v1/organizations/plugins/{plugin_id}` and compare `served_version_id` with the `id` that the create-version call returned.

**Are the IDs different on a pinned plugin?** That is the expected result. Choose the version with `POST /v1/organizations/plugins/{plugin_id}` and the body `{"served_version_id": "pluginver_..."}` when you want members to have it.

**Are the IDs different on an unpinned plugin?** This is rare, and it can occur while a version saved in claude.ai waits for its content scan. The same request can serve your upload, but it also pins the plugin. A pinned plugin cannot be unpinned through the API or in claude.ai, and later uploads stop being served automatically. Make the request if you are prepared to choose each later version explicitly.